# Design note: what each dependency does in a hand-built MCP App

A TypeScript MCP App (an interactive UI attached to a Model Context Protocol tool) that is set up manually pulls in its packages with two commands:

```bash
npm install @modelcontextprotocol/ext-apps @modelcontextprotocol/server @modelcontextprotocol/node @modelcontextprotocol/express express cors
npm install -D typescript vite vite-plugin-singlefile @types/express @types/cors tsx
```

| Package | What the app uses from it |
| - | - |
| `@modelcontextprotocol/ext-apps` | The `App` class in the UI; `registerAppTool`, `registerAppResource` and `RESOURCE_MIME_TYPE` from `@modelcontextprotocol/ext-apps/server` |
| `@modelcontextprotocol/server` | `McpServer` and `createMcpHandler` |
| `@modelcontextprotocol/node` | `toNodeHandler` |
| `@modelcontextprotocol/express` | `originValidation` |
| `express`, `cors` | The HTTP server and the `cors()` middleware |

The `ext-apps` package serves both halves of the project. On the server it helps register tools and resources, and on the client its `App` class lets the UI communicate with the host.

The remaining runtime packages meet in the HTTP layer, where `createServer` is the app's function that returns a configured `McpServer`:

```typescript
const expressApp = express();
expressApp.use(cors());
expressApp.use(originValidation(["localhost", "claude.ai"]));
expressApp.use(express.json());

const handler = toNodeHandler(createMcpHandler(createServer));
expressApp.all("/mcp", (req, res) => void handler(req, res, req.body));
```

Once Express listens on port 3001, the MCP server is reachable at `http://localhost:3001/mcp`. The `originValidation` line turns away browser requests from every site except localhost and claude.ai.

Among the development dependencies, `vite` and `vite-plugin-singlefile` are replaceable. They bundle the UI and its assets into one HTML file as a convenience. A project may use another bundler or serve unbundled files instead, on the condition that it configures the Content Security Policy (CSP).